A new hire at a commercial landscaping company on Claude Enterprise is asked to build a spending report and finds a colleague's old notebook that calls four URLs. She can't tell whether to copy them or look for something current.

The notebook uses the Claude Enterprise Analytics API reports `usage_report`, `cost_report`, `user_usage_report` and `user_cost_report`, all under `/v1/organizations/analytics/`. These four are legacy, but they remain supported, so the notebook's calls are still usable.

Their newer alternative is the Usage and Cost Analytics API, which is in beta and has two endpoints:

- `GET /v1/organizations/analytics/usage` for token counts and request counts
- `GET /v1/organizations/analytics/cost` for cost in USD

She can write her report against these two, sending `anthropic-beta: analytics-usage-cost-2026-08-24` and an `anthropic-version` header with each request, and leave the notebook as it is.